To compare leading models for creative coding, Sett measured the human work left over once the AI had done its share. According to Sett CTO Yoni Blumenfeld, Claude needed the least refinement of the models tested to reach a finished state, and Sett went on to build on Claude, running Opus 4.5 as its core model. Sett calls this internal measure the "Last Mile."